`cache_control` and `client.messages.countTokens` both help with cost in the Claude API TypeScript SDK, but they do different jobs. The first is a field on `client.messages.create` that enables prompt caching, lowering what repeated context costs after the first request. The second performs token counting, which supports an input cost estimate before a request is made.

```typescript
// Token counting: estimate
const countResponse = await client.messages.countTokens({
  model: "claude-opus-5-6",
  messages: messages,
  system: system,
});

// Prompt caching: cheaper repeated context
const response = await client.messages.create({
  model: "claude-opus-5-6",
  max_tokens: 16000,
  cache_control: { type: "ephemeral" },
  system: system,
  messages: messages,
});
```